The `permissionMode` value in a Claude Agent SDK subagent's `AgentDefinition` takes effect when the main session is in `default` or `dontAsk` mode. Two values are restricted even then. Claude Code never applies `"bypassPermissions"` from the definition, an exception that requires Claude Code v2.1.267 or later. It applies `"auto"` only if auto mode, in which a model classifier approves or blocks actions, is available to that subagent.